The site configure.dev is where a user of Configure, a memory that travels between AI assistants, manages their profile directly. There the user can see, edit or delete anything in the profile. The same site lets the user disconnect Claude, which connects to the profile through the Configure Memory plugin in the Claude marketplace.